**Code review: a prompt that triages bug reports with Claude Haiku 4.5**

The change under review adds this prompt:

```text
Look at the bug report, tag it, find the component, and summarize it.
```

**Comment 1: the steps are squeezed into one sentence.** The tag depends on the component, so the component has to be identified first, and none of the steps may be skipped. When sequence or completeness matters, instructions for Claude belong in a numbered list or bullet points, one step after another.

**Comment 2: no output format is stated.** Current Claude models, Claude Haiku 4.5 among them, respond well to explicit instructions. Saying what shape the answer takes and what limits apply can improve it.

**Comment 3: the prompt assumes team knowledge.** Claude is best treated as a very able new hire who has not seen our conventions, so the allowed tags have to be spelled out. More precise explanation gives a better result.

Suggested revision:

```text
Triage the bug report below by following these steps in order:
1. Name the affected component.
2. Choose one tag from this list: crash, wrong-output, slow, cosmetic.
3. Summarize the problem in no more than two sentences.

Reply with three lines, labeled Component, Tag and Summary.
```

**Comment 4: the follow-up idea needs testing.** The author plans to add a technique from Anthropic's prompting best practices that names a different Claude model. A technique tied to a named model should be regarded as measured on that model, so run it against our own evaluations before shipping it on Claude Haiku 4.5. The three fixes above rest on advice that names no model, and such advice applies to current Claude models, which include Claude 4.6 and later models and Claude Haiku 4.5.